A data analyst, Jorge, tidied his team's cloud storage on Friday, deleting an old bucket and renaming a spreadsheet. On Monday the reporting agent would not run a single command. It is a Claude Managed Agents session on Amazon Bedrock (beta API), and its errors can be filtered through the List Events endpoint:

```
GET /anthropic/v1/sessions/{session_id}/events?types[]=session.error&order=desc
```

The newest event holds an error with `type: "s3_not_found_error"`. This type means that the bucket of a mount does not exist, or that the object of a copy does not exist. The whole agent seems stuck because no tool runs in the sandbox until the sandbox starts successfully. Jorge reads the error's `message` and `path` fields (`path` can be null) and compares the session's bucket and object names with what is really in S3.